**I'm new to Claude Code hooks. Mine fires on every single edit, but I only care about my API route files. Can I narrow it down?**

Yes, inside the script. A hook runs on each action that matches it, so a build-phase hook should be fast and scoped to the file that changed. Read the edited path, then use a `case` statement that exits 0 for anything irrelevant:

```bash
file=$(jq -er '.tool_input.file_path')
case "$file" in
  */claims-api/routes/*.py) ;;
  *) exit 0 ;;
esac
```

Python files under `claims-api/routes/`, the endpoint folder in Claude Academy's example, continue to the rest of the script. Every other file ends the hook at once. The leading `*/` lets the pattern match an endpoint file whether it sits in the repo or in a worktree.